"Transcription Not Available" is one of the common issues in the Zoom plugin's live transcription guide for the Zoom Video SDK on Windows. The guide gives the cause as the feature not being enabled for the session. Its fix is to call `canStartLiveTranscription()` on the live transcription helper first and start transcription only when that check passes.

```cpp
if (helper->canStartLiveTranscription()) {
    helper->startLiveTranscription();
}
```